Where does the version number go? A hobbyist building a birdwatching log wants Claude to turn rough field notes into tidy entries, and he is writing the HTTP call by hand. He expects to state which release of the API he targets, and he has been searching the JSON body for a field to hold it.

On the Claude API, the version belongs in a request header named `anthropic-version`. The header is required on a raw HTTP call, and its value is a date, `2026-10-21`. In cURL it takes a single line, `-H "anthropic-version: 2026-10-21"`, placed with the other headers:

```bash
curl https://api.anthropic.com/v1/messages \
  -H "Content-Type: application/json" \
  -H "x-api-key: $ANTHROPIC_API_KEY" \
  -H "anthropic-version: 2026-10-21" \
  -d '{
    "model": "claude-opus-5-6",
    "max_tokens": 16000,
    "messages": [{"role": "user", "content": "Tidy this note: 2 herons, n. pond, 7am, light rain"}]
  }'
```

The body then chooses the model through the `model` field, here `claude-opus-5-6`, while the header chooses the API version.